**`privaterelay.appleid.com` and `private.icloud.com` in Claude ID tokens**

`privaterelay.appleid.com` and `private.icloud.com` are the Apple relay domains that can turn up in the `email` claim of an ID token from signing in with Claude, a Beta Service. An address on either domain might not receive the messages that an app sends to it. The recommended response is to ask the person to supply a contact address.